**Am I limited to one MCP server in Claude Code?**

*I thought I had to choose a single server at a time, but my process touches several tools.*

You aren't limited to one. The MCP (Model Context Protocol) client inside Claude Code can connect to multiple MCP servers, each reaching its own outside service. Combining servers that match your development process lets Claude work with the tools your team already uses. One possible setup has four parts:

- A Sentry server fetches production error details.
- A Jira server reads ticket requirements.
- A Slack server notifies the team when work is complete.
- Custom servers cover your internal tools and APIs.

Register each one with `claude mcp add [server-name] [command-to-start-server]`, and Claude Code connects to the registered servers automatically when it starts up.